**How widely was AI actually used at Mercari, and was there a catch?**

The description of Yu Nakai's Code w/ Claude 2026 session, "Toward human-on-the-loop: How Mercari is transforming our software development into AI-native," gives two adoption figures. It says 100% of Mercari's employees used AI and that 70% of the company's production code was AI-involved. The catch it names is that expertise had become trapped in individual chat logs. In other words, adoption was universal across employees, yet know-how was stuck in each person's own AI conversations. That problem is the starting point for the talk, in which Nakai shares how Mercari built Agent-Spec Driven Development (ASDD) and an Agent Harness.